**Q: I'm nervous about hooking my email and files up to Claude Cowork. What if I accidentally wipe something or send a message I didn't intend? Has anyone got past that?**

Betty Woods, Scaled Success Lead for Global Programs at Miro, had the same worry. She told Anthropic that early on she was afraid to connect Google Drive or Gmail in case she accidentally deleted something or sent an email she didn't mean to, and that the fear delayed workflows she could have built sooner. Her concerns vanished once she read how the permissions were structured. As she described them: "You pick which folders and tools Claude can reach, and it can't touch anything outside that."